**Our platform team won't create a Google service account per Kubernetes service account. Does that block our GKE pods from federating to the Claude API?**

It doesn't. Workload Identity Federation (WIF), which trades a workload's signed identity token for a short-lived Claude API access token, has a second path on Google Kubernetes Engine (GKE) that skips the Google service account binding. Each pod mounts a projected `serviceAccountToken` volume, and the token comes from the cluster's own OpenID Connect (OIDC) issuer:

```text
https://container.googleapis.com/v1/projects/PROJECT/locations/REGION/clusters/CLUSTER
```

Notice that the URL contains the project, region and cluster name. This issuer belongs to one cluster only, whereas the binding route uses Google's `accounts.google.com` issuer. For the setup, follow the WIF with Kubernetes pattern rather than the Google Cloud one.